With Claude Fable 5.2, Claude Opus 5.6 or Claude Sonnet 5.6 on Bedrock, a discounted retry after a refusal is offered through Amazon Bedrock (bedrock-runtime). A separate group of six gets it on Amazon Bedrock: Claude Opus 5.5 and Claude Opus 5, Claude Fable 5.1 and Claude Fable 5, Claude Mythos 5.1, and Claude Sonnet 5.5. No model appears in both groups. In each case the discount is fallback credit, in beta on the Messages API.